**We set modest spend caps a while back on our Standard/Premium Claude Enterprise plan. They'll behave the same once we move to the single Enterprise seat, right?**

They won't, so check them before the move. After a seat-based organization moves to the single Enterprise seat, its spend limits count all usage, not just usage credits (the credits that let people keep working past their seat's included limits). A limit that was comfortable when it covered only those credits can quickly block your users. Open Organization settings > Usage ahead of the transition and review all three kinds: organization, group, and individual limits. The Claude Enterprise seat type migration guide has more detail.